**Confirming that a build or test passed during a plugin eval**

To verify that a build or test succeeded within a Claude Code plugin eval run, where custom-code graders are unavailable, combine three pieces. First, word the case's prompt so that Claude runs the build or test and records the outcome in a file. Second, add a grader on that file. Third, confirm that the command really ran, which `claude plugin eval` supports through a `tool_used` grader whose `input_match` names the command.